**Q: I've been avoiding hooks in Claude Code because they only handle fixed rules, and my check is more of a judgment call that I can't script. Am I stuck?**

You aren't. The basic kind of hook is a shell command that Claude Code runs at a specific lifecycle point, and it suits deterministic rules. Claude Code also offers two other kinds for decisions that require judgment: prompt-based hooks and agent-based hooks. Both use a Claude model to evaluate the condition. Choose by the nature of the decision. When a fixed rule can settle it, a shell command hook fits. When the condition needs to be weighed, look at a prompt-based or agent-based hook.